**Each of our customers has their own server address. How do I list that as one connector in Claude's directory?**

Handle it in Connection, the first step of the Connectors Directory developer portal at claude.ai/directory/manage. You connect the MCP server you're submitting by pasting its `https://` URL or by choosing a custom connector you've already added to Claude. Since your customers don't share one address, select **Users connect to different URLs**, then choose either **Multiple URLs** or **URL pattern**.

Both options carry a publishing condition: the listing can be published only once it has the **Verified** label. The default approval as a Community connector isn't enough to publish such a listing.